# Decision guide: transfer, reorder or both in StockPilot

StockPilot is the example inventory agent in Anthropic's `anthropics/cwc-workshops` repository. Its reorder-policy skill gives Claude rules for the case where one warehouse is low on a SKU (product item) and another has surplus.

| Path | When the skill chooses it |
|---|---|
| Transfer | The surplus warehouse has more than 30 days of cover for itself, the 3–5 day transfer beats the best supplier lead time, and the quantity needed is about 200 units or fewer. |
| Reorder | No warehouse has surplus, the quantity is large, or supplier lead time is comparable to transfer lead time anyway. |
| Both | The shortage is urgent and large. A bridge quantity is transferred now, and a purchase order (PO) covers the remainder. |

The three transfer conditions apply together, and WH-CENTRAL is the default warehouse to draw from. Whichever path is taken, Claude must state the choice and the reason for it.

**If the path includes a PO, is it urgent?** The skill compares `on_hand / avg_daily_sales` with `lead_time_days`. A smaller first number means the stock will be gone before the order arrives. In that case the supplier with the shortest lead time wins even if another is cheaper, and the PO carries the note "expedited".

**Does the PO meet the compliance rules?** Three checks apply:

- A SKU that already has an open PO covering the need must not get a second one.
- Any single PO over $10,000 needs a one-line rationale included with it, so that ops can copy it into the ERP (enterprise resource planning system).
- When more than five POs are placed in one task, Claude ends with a one-line total of committed spend.